A school governor hears that several staff members have linked Claude to an outside library of lesson resources. Before the next meeting he wants to know who is behind that library and how it is paid for.

The staff are using the Oak National Academy connector from the Claude marketplace. Its listing states that Oak National Academy is a publicly funded, independent body sponsored by the UK Department for Education. Those are three separate points he can report: the funding is public, the body is independent, and its sponsor is the Department for Education.

He should keep Oak's status apart from what Claude writes. The same listing says that Claude's outputs are AI-generated and not endorsed by Oak, even when the connector gives Claude access to Oak's resources for England's national curriculum.